**The `mcp-proxy` and `cloudflared` container logs**

`mcp-proxy` and `cloudflared` are two containers in the `mcp-tunnel` Deployment that Anthropic's Helm chart installs for Claude Platform MCP tunnels, a research preview feature. Their pod logs are what to check when end-to-end verification fails, meaning that a Managed Agent session or Messages API request to the tunnel URL did not work. The `-c` flag of `kubectl logs` picks the container, so the same command is run once for each:

```bash
kubectl -n mcp-tunnel logs deploy/mcp-tunnel -c mcp-proxy
kubectl -n mcp-tunnel logs deploy/mcp-tunnel -c cloudflared
```